The Zoom Team Chat API and the Zoom Chatbot API authenticate differently, as the Zoom Plugin's API Selection Guide compares them. The Team Chat API uses the OAuth authorization_code flow, requires user login and consent, and yields a token scoped to the user's data only. The Chatbot API uses the client_credentials flow, needs no user login, and yields a token scoped to bot actions only.